An estate agent named Colm asks Claude to turn inspection notes into property listings. His instructions have grown to a page of rules, yet one listing comes back as a paragraph, the next as bullets, and "cosy" sometimes gets read as a defect.

Adding examples to the prompt addresses this. The evaluation set of the Claude Cookbook guide "Retrieval augmented generation" (July 2, 2024, from the Claude 3 era) says that including examples improves Claude's performance on complex tasks in three ways: it reduces misinterpretation, it keeps structure and format consistent, and it produces more accurate outputs.

Colm's symptoms line up with the first two. He can paste sample inspection notes into his prompt, each followed by the finished listing he would have written himself, and then add the new notes. The samples show the layout and the intended meaning that his rules only described.